An organization's booking policies and an individual's Robin permissions both still apply when Claude books desks or plans office use in the Robin workplace platform. Claude operates as whichever user is signed in and stays within those two boundaries. This description of Claude's role comes from the integration's own Claude marketplace listing, Robin (Workplace).